An organization on Claude Platform might want batch output to be downloadable from the Console in one workspace but not in another. That arrangement is supported, because the setting can be applied workspace by workspace. Blocking it everywhere at once is also an option through an organization-level setting. In both cases the control disables downloading Message Batches API results in the Console.